**Q: My plan for picking a provider for self-hosted Claude Managed Agents is to try each one and see what throws errors. Good enough?**

That test has blind spots, because a missing feature doesn't always produce an error. A provider can look fine while a feature that your agents need is quietly absent.

Work from a list instead. The `inference.provider` setting names the backend that answers your server's model calls: `anthropic` (the Claude API), `bedrock`, `vertex`, `foundry`, or `gateway` (your own model gateway, which also has a `format` setting). Write down the features your agents use and check each one against the candidate before you choose or switch. Read the provider's own documentation as well, since support can vary by model and by region.